**Q: As I understand it, the daily-brief bot's Slack token only lets it post in the destination channel I picked. True?**

That is mistaken. In the daily-brief Managed Agents quickstart (anthropics/claude-quickstarts), Slack posting is limited by channel membership, not by scope. The bot token can post to any channel the bot is in, and the bot has to be in the channels it monitors in order to read them. The run steps in `agent.md` tell the agent to post only the brief and only to the destination, but that is just a prompt rule. The README therefore advises keeping the bot out of any channel it does not need.